At a company that makes scheduling software, engineering manager Ruth Okafor has a rule that a second person looks over every change to the product's code. Her team's AI agents are the exception, and she wonders how to bring them under the same habit.

Anthropic's changelog entry of September 3, 2026 addresses this with `ant apply`, a command added in version 1.30.0 of the ant CLI command-line tool. The entry says: "Your agents can now change through the same review as your code." This works because the agents and their related resources (environments, skills, memory stores, and deployments) are described in files in the repository, where the code already lives.

For Ruth's team, a change to an agent becomes an edit to a file, which goes through the usual review. An engineer runs `ant apply` and approves the plan that it prints.